Which browser Claude Cowork picks for a web task by default depends on the user's history. Someone without the Chrome extension, or someone who hasn't used a browser in Cowork before, gets Claude Desktop's built-in browser as soon as its gradual rollout reaches them. For someone already working with the extension, the arrival of the built-in browser doesn't replace their default, and Cowork web tasks continue to go through Claude in Chrome.